Claude Science is now part of Claude, Anthropic's assistant, and a user gets it by turning it on there. It used to be delivered as a standalone program, the Claude Science desktop app, but that app has closed. Anyone who wants Claude Science today should enable it in Claude and should not look for a separate download.